**Where ZDR eligibility and HIPAA eligibility diverge**

Eligibility for zero data retention (ZDR) doesn't bring HIPAA eligibility with it. If your organization has HIPAA readiness enabled, don't send protected health information through a Claude Messages API feature rated "No" for HIPAA, even when it qualifies under Legacy ZDR and Enterprise Frontier Safeguards ZDR (beta). The platform features in that position are threshold compaction, thinking titles, cache diagnostics (a qualified ZDR rating), and four tools: tool search, advisor, browser use and web fetch. From `web_fetch_20260209` onward, web fetch also needs dynamic filtering disabled to keep its ZDR status.